Researchers at a materials lab keep weeks of simulation output in their agent sessions' volumes. The lab runs self-hosted Claude Managed Agents on GKE, and GKE removed the Agent Sandbox `v1alpha1` API before the environment was switched to `v1beta1`. The administrator must now reinstall the sandbox chart, the Helm chart that runs the dispatcher and sandbox pods, and the researchers ask what they'll lose.

Their sandboxes, volumes and network policies all survive the reinstall procedure. What it erases is Helm's history for that release. The procedure removes that history with `kubectl -n cma delete secret -l owner=helm,name=cma` before running `helm install`, and it doesn't use `helm uninstall`.

There is also an interruption to plan for. Until the reinstall finishes, no session gets a sandbox, so the administrator should tell researchers when the work will happen.